Pricing a quote from an operation list written for the wrong revision is prohibited in Anthropic's Claude for Manufacturing plugin. Such a routing remains on the `routings` tab with the mark `revision_mismatch` and is displayed as superseded. A routing that carries no revision is handled differently: nobody presumes it is current, it is labeled revision-unknown, and it is usable only if each affected line bears that label. The skill bound by both of these rules when quoting is `quote-build`.